**Labels on KMS keys are just optional tags, right? I was going to leave them off the key I'm making for Claude.**

One label is mandatory here. A Google Cloud KMS key used for customer-managed encryption keys (CMEK) in Claude must carry the organization label, and verification fails without it. The label key is `anthropic-org-<ORGANIZATION_UUID>` and its value is `true`. Replace the placeholder with your Anthropic organization ID in lowercase, without the `org_` prefix.

In the Google Cloud console, add it under **Additional settings** > **Add label** while creating the key. With `gcloud kms keys create`, pass:

```bash
--labels=anthropic-org-<ORGANIZATION_UUID>=true
```

A key you already own can be used too, but only after you add this label to it.